Mechanics at a bicycle workshop consult a service assistant that keeps component manuals in one long Claude Sonnet 5.5 conversation. For simple torque lookups the app lowers the reasoning level for the entire request, expecting savings, yet those requests cost more.

Anthropic priced this situation in October 2026 on the Messages API, using prompt caching with the 5-minute duration. On Claude Sonnet 5.5, with 101,000 tokens cached, the prompt side of one request came to $0.20 with a top-level effort change and $0.25 with a system prompt edit, at list prices. A per-message effort change or a mid-conversation system message came to $0.010, since the cached history stayed readable.

The app should lower effort per message, and add any new instruction as a system message. On the Claude API, a system prompt edit on a request that returns an earlier thinking block can fail with a 400 error.